**Q: A teammate sent me a Claude Code plugin as a zip file. Do I have to unpack it first, since `--plugin-dir` only takes folders?**

No unpacking is needed. Claude Code 2.1.128 (May 4, 2026) made `--plugin-dir` accept `.zip` plugin archives in addition to directories:

```bash
claude --plugin-dir ./my-plugin.zip
```

If the archive is hosted online, there's a second option. Version 2.1.129 (May 6, 2026) added the `--plugin-url <url>` flag, which fetches a plugin `.zip` archive from a URL:

```bash
claude --plugin-url https://example.com/my-plugin.zip
```

A plugin fetched with `--plugin-url` is for the current session.